The knowledge annotation on a task list is a step in Claude Academy's AI Capabilities and Limitations course, done after probing an AI model's knowledge of your field in the Outsider Test exercise. For each task you might give the model, you add a flag with one of two values. Either you can lean on the model's own knowledge, or you need to bring the knowledge yourself through context, documents, or search.